**Q: We go through a Claude apps gateway that has spend limits. Where in Claude Code can I see mine?**

Claude Code 2.1.251 added two places to look. The `/usage` command gained a Spend limit bar, and the status line gained a field named `rate_limits.spend_limit`.

```
/usage
```

Both additions are for developers behind a Claude apps gateway with spend limits, which matches your setup. Run `/usage` when you want to check the bar on demand, and use the `rate_limits.spend_limit` field if you want the spend limit available to your status line while you work.